**Q: I've been a buyer for years, and every day starts with working out which purchase orders to chase first in Infor M3. What would the Infor plugin for Claude do for me?**

The part built for you is `m3-buyer`, one of the components of the Infor Industry AI for Claude plugin. It runs the operational buyer's work in Infor M3. That includes a morning view of what needs attention today, with items ranked by the orders that depend on them. It also deals with purchase orders that are late, unconfirmed, blocked or not yet sent. According to the plugin's Claude marketplace listing, it works on live M3 data, puts every change behind an explicit yes, and requires the M3 connector (M3 BE MCP).